**Choosing where to put skills in a new plugin**

An author starting a new Claude Code plugin should place its skills in `skills/`, in the form `skills/my-skill/SKILL.md`. Some plugins store skills differently, as single Markdown files with no folder per skill, for example a file named `custom-cmd.md`. Claude Code accepts that flat format as well as the folder format. The directory that holds these flat `.md` skill files is `commands/`, located at the plugin root.